**Reading a refused `/login` for a gateway on declared public space**

Two refusals from Claude Code's `/login` come with a diagnostic. One states the address the machine connected from; it occurs behind NAT, in a container or WSL2, or on a VPN with an address pool outside the declared block. The other states a `NO_PROXY` entry to add, because `HTTPS_PROXY` covers the gateway host. Both apply on v2.1.268 or later when the self-hosted Claude apps gateway sits inside a public block listed in the managed setting `gatewayInternalNetworks`.